**Working folder for a design doc in Claude Cowork**

The working folder is the single folder that Claude reads from and writes to during a Claude Cowork task. For a design doc, drag in the RFC (design proposal) template, the one-pager or notes already written, related past RFCs and the service's architecture diagram, then point Claude at the folder. Claude writes the draft, the alternatives table and the diagram back to the same place. An example folder is `RFCs / 0087-streaming-events`, holding `rfc-template.md`, `notes-streaming-migration.md` and `current-pipeline-diagram.png`.